Some computers have no mobile device management (MDM) policy for Claude Code, and an admin can still apply Claude Desktop SSH controls to them. For users signed in to Desktop with a Claude account, the `sshConfigs`, `sshHostAllowlist` and `disableDesktopLocalSessions` keys can be written to a file on each such computer. That file is Claude Code's managed settings file, which a Mac keeps at `/Library/Application Support/ClaudeCode/managed-settings.json`.